**How to call Update Slack Channel for Claude Tag with curl**

Update Slack Channel is a beta Claude API endpoint that edits the settings stored on a Slack channel set up for Claude Tag. These steps build a request to it from a shell.

1. Put the channel's identifier in `$ID` and your key in `$ANTHROPIC_API_KEY`.
2. Add the headers. Both `anthropic-version` (a string) and `anthropic-beta` (an array of `AnthropicBeta` values) are optional for this endpoint. The call below sends `2026-10-21` for the first and `experimental-claude-tag-2026-10-21` for the second.
3. Write a JSON body with a `settings` object. Its type is `BetaClaudeTagSettingsUpdate`, and it contains the settings you want to change.
4. Send the request as a POST to `/v1/organizations/claude_tag/slack_channels/{id}`.

```bash
curl https://api.anthropic.com/v1/organizations/claude_tag/slack_channels/$ID \
    -H 'Content-Type: application/json' \
    -H 'anthropic-version: 2026-10-21' \
    -H 'anthropic-beta: experimental-claude-tag-2026-10-21' \
    -H "Authorization: Bearer $ANTHROPIC_API_KEY" \
    -d '{
          "settings": {}
        }'
```

The `settings` object here is empty. Since every setting left out of a request stays unchanged, you place inside the braces only the ones you intend to alter.

A successful call answers with status 200 and a `BetaClaudeTagSlackChannel` object. That type describes a Slack channel set up for Claude Tag. It carries the settings the channel stores or, with `include_inherited`, the settings that apply in the channel.